**Q: So did building an email tool actually change Jared Sires's job at Anthropic? I heard he moved into product.**

That is correct. After building CLAFTS (Claude Drafts), his Gmail tool for drafting customer replies, Sires went from account executive to product manager of Anthropic's go-to-market (GTM) team. Anthropic's June 5, 2026 article describes the role as focused exclusively on identifying problems in how the sales organization operates and building Claude-powered solutions to fix them. In that role he had built tools that automate customer communications, research customer backgrounds before calls, and generate follow-up emails from meeting transcripts. Sires called the career shift "the most empowering thing I've ever experienced."